**Q: Our AWS organization policy blocks outside accounts. For Anthropic's customer-owned S3 storage, what's the least an exception must let through if we don't go account-wide?**

For Enterprise Frontier Safeguards (EFS) customer-owned storage on Amazon S3, in beta, a narrower exception must allow two calls:

- `sts:AssumeRole`
- `sts:SetSourceIdentity`

The callers are IAM roles in Anthropic's AWS account, with names that begin with `anthropic-storage-broker-` or `anthropic-review-broker-`. Cover both prefixes. Allowing those two calls should be enough, with one caution: Anthropic has seen the **Test setup** check in the Claude Console pass only with the account-wide exception, the broader alternative.